**Node.js 18 and an internet connection**

Version 18 is the minimum Node.js release, and an internet connection is needed for PDFs fetched remotely, for example from arXiv. A machine with Node.js 18 or anything newer, plus internet access for those remote documents, meets the stated requirements of Anthropic's interactive tool for marking up and signing PDFs. That tool is the PDF Viewer plugin in the anthropics/knowledge-work-plugins GitHub repository.